**Replaying a transcript to an earlier model**

Fallback logic sometimes resends a stored conversation, thinking blocks included, to a previously released Claude model. The Claude API drops, on that request, any thinking block that the receiving model can't read. This always applies when the blocks came from Claude Fable 5.2 or Claude Mythos 5.2, since every earlier-released model lacks the ability to read them. The model switch itself also forces a full prompt cache rebuild, because caches belong to a single model.